**I'm new to this. The Python examples I find all create a Claude API client and read an API key. How do I run one on Claude Models on Google Cloud (Anthropic managed)?**

Replace two things in the example: the import and the client constructor. In Python the client is `AnthropicGoogleCloud`, which is in beta and installs with `pip install -U "anthropic[google_cloud]"`.

```python
from anthropic import AnthropicGoogleCloud

client = AnthropicGoogleCloud()

message = client.messages.create(
    model="claude-opus-5-6",
    max_tokens=1024,
    messages=[{"role": "user", "content": "Hello, Claude"}],
)
print(message)
```

No API key is involved, since the client resolves your Google credentials. Before running it, finish account setup, get the `roles/claude.user` role on the project, configure Application Default Credentials, and set `ANTHROPIC_GOOGLE_CLOUD_PROJECT` and `ANTHROPIC_GOOGLE_CLOUD_WORKSPACE_ID`. Anyone with a zero data retention arrangement should first check that it applies to Claude Opus 5.6, the model in this example.